The DCF Assumptions table and the DCF Sensitivity Matrix are two additional tables in Task 5 (Report Assembly) of the initiating-coverage skill, from the equity-research plugin in Anthropic's anthropics/financial-services repository. DCF means discounted cash flow. The assumptions table is taken from the first 20 rows of columns A-C (Assumption, Value, Source) on the financial model's `DCF` tab. The matrix is read in full from the `Sensitivity Analysis` tab, with WACC (weighted average cost of capital) values as row headers and terminal growth rates as column headers.